Onboarding clinic students for a semester, with procedures, a walkthrough of the tools and practice exercises, is the job of `/legal-clinic:ramp` (Student Ramp). Its mirror at the close of the semester, which writes case handoff memos, is `/legal-clinic:semester-handoff` (Semester Handoff). If the clinic has configured formal review supervision, the professor has a review queue in `/legal-clinic:supervisor-review-queue` (Supervisor Review Queue). The plugin holding these agents is `legal-clinic`, part of Anthropic's Claude for Legal repository.